An online bookstore runs two workloads on one Claude model: a live shopping chat and a nightly job that rewrites catalog blurbs. The developer wants to manage rate limits for the two separately and has started writing a throttling layer by hand.

Claude in Microsoft Foundry allows multiple deployments of the same model, each with a different name, to manage separate configurations or rate limits. A deployment is a model instance called through the API, and one Foundry resource can contain several.

The bookstore deploys the model twice, naming one deployment `shop-chat` and the other `nightly-blurbs`. Because the deployment name is the value sent in the `model` parameter, the chat service passes `shop-chat` and the nightly job passes `nightly-blurbs`. Names are fixed once a deployment is created, so they need to be settled beforehand.